**Why "use the latest one" books the wrong room**

An office manager named Ingrid starts planning a team offsite through Claude, then starts a client workshop. She asks Claude to add room 3 to the offsite, and the room lands on the workshop. The company's MCP (Model Context Protocol) server was written to pick each person's most recent event by default.

A developer suggests looking events up by name instead, but that can fail too, because two events can have the same name. Both approaches leave the server guessing.

Handles fix both problems. A handle is an ID that the server returns to Claude when a tool creates a record. Each event gets its own handle, and the handle never changes. Claude knows from the chat which event Ingrid means, so it sends that event's handle when it calls the tool that books the room.